**I'm new to hooks in Claude Code and setting up my first prompt hook. It has a `model` field. Can I write something short like `haiku` there?**

You can, on Claude Code 2.1.330 or later. That release, dated November 20, 2026, changed prompt hooks to accept model aliases in their `model` field. An alias is a short name for a model, and `haiku` and `sonnet` are both examples that the field takes.

Because alias support in prompt hooks came with 2.1.330, confirm your installed version before relying on it:

```
claude --version
```